`"cloud"` is the value of an environment's `config.type` that runs the session container on Anthropic's infrastructure in Claude Managed Agents. The container is where an agent's tools execute: bash commands, file operations and code. The only other value is `"self_hosted"`, which moves tool execution to the developer's own infrastructure. The setting lives on the environment, so the environment is what determines where tools run.